At a university's research computing office, Priya looks after Claude Desktop for faculty who connect through Google Cloud. She has heard that chat and Claude Cowork now share a single message box by default, and she needs to know where an administrator changes that.

The feature is unified Claude, and admins have two ways to control it. The first is the Unified Claude switch in the Enterprise Admin Console. The second is the `desktopHome` setting, which Priya can deliver through MDM or through a bootstrap server. The values matter if she takes the second route. An unset `desktopHome` reads as `standard`, which turns unified Claude on, while `off` turns off both chat and Cowork and leaves Claude Code. The on-by-default behavior applies to current versions of Claude Desktop through Amazon Bedrock, Google Cloud, and Microsoft Foundry.